Five days versus five weeks is how one hackathon builder measured the time saved by not constructing his own agent infrastructure. Speaking about a factory-maintenance system that he co-built for the Built with Opus 4.7 hackathon, Adam Hnaien said, "That's the difference between shipping ARIA in five days and shipping ARIA in five weeks." ARIA stands for Adaptive Runtime Intelligence, and the hosted Anthropic product that he credited for the shorter timeline was Claude Managed Agents.